# Troubleshooting: a Claude Tag setting is not what my script set

**Applies to:** the Claude Tag API (beta, header `experimental-claude-tag-2026-10-21`), which configures Claude Tag, the feature that lets people mention Claude in Slack channels and get answers in the thread.

## Symptom 1: the value was stored, then changed

Your script wrote a channel's instructions successfully. Days later, the channel holds different text.

**Likely cause:** someone edited the same setting by hand. Claude Tag accepts changes from the API, from claude.ai, and from Slack, and the most recent one wins no matter where it originated. A value set through the API gets no special protection.

**Fix:** send the intended value again, since your request then becomes the later change. To cut down on repeats, use Claude Tag read-only mode. It blocks most manual changes but not every one, so keep auditing the settings you care about.

## Symptom 2: reads work, but you cannot store settings

Listing workspaces succeeds, yet setting up a channel does not.

**Check the key's scopes:** an Enterprise Admin API key needs `read:claude_tag`, plus `write:claude_tag` to make changes.

**Check the organization's configuration:** when an organization has a restricted compliance configuration, zero data retention being one example, the only requests it can send to this API are `GET` and `DELETE`.

## Symptom 3: the API is not usable at all

**Check the organization type:** only Claude Enterprise organizations have access to the Claude Tag API. Also confirm that Claude Tag is set up with at least one Slack workspace or Enterprise Grid, and that each request carries the beta header, which the SDK and the `ant` CLI add for you.